**The pairing principle**

The pairing principle is one line of the typography-only prompt, the font-focused system-prompt block in the Claude Cookbook guide "Prompting for frontend aesthetics" (October 21, 2025). It holds that high contrast between fonts is interesting, and it gives Claude three ways to get there: display plus monospace, serif plus geometric sans, or a variable font used across weights. The exact line is:

```text
**Pairing principle:** High contrast = interesting. Display + monospace, serif + geometric sans, variable font across weights.
```